Validation of a `fallbacks` list, in the Claude API's server-side fallback beta, happens before the first model runs. The API checks the request against every named model, so after each attempt's settings resolve, it must be valid as a direct request to each one. Schemas are a special case. The API can accept a schema that it can't enforce on a fallback model. When that happens, no attempt runs on that model or on later entries, and you receive the refusal.